**Split-pane mode requirements**

Split-pane mode shows the teammates of a Claude Code agent team in panes that you switch between, and it requires tmux or iTerm2. The alternative, in-process mode, is the default and works in any terminal; there, teammates appear in the agent panel below the prompt input. Teammates are the Claude Code instances coordinated by a lead session. Agent teams are experimental, and the split-pane requirement is a current limitation.